June 15 and August 5, 2026 each ended availability for a Claude Opus model on Anthropic-operated platforms, so requests to those models fail there. The June 15 retirement followed a deprecation on April 14, 2026 and applied to `claude-opus-4-20250514`. The August 5 retirement followed a deprecation on June 5, 2026 and applied to `claude-opus-4-1-20250805`. Status and dates can differ on Amazon Bedrock and Claude Models on Google Cloud (Google managed), since partners operate those platforms.